**What is the Honeybadger plugin that shows up in the Claude marketplace?**

The Honeybadger plugin in the Claude marketplace is Honeybadger's official MCP server, according to its listing. The listing's one-line summary reads "Investigate production errors, query logs, and manage dashboards and alarms from your AI assistant," which names its three areas: error investigation, log queries, and the management of dashboards and alarms. Honeybadger describes the server's purpose as giving an AI assistant the production context it needs to debug issues. The work happens from within the assistant, and the listing offers an "Add to Claude" button for connecting it.